**Q: Can the rfq-to-quote skill sign off its own geometry estimate?**

It cannot. The design step (step 7) of `rfq-to-quote`, a skill in the Claude for Manufacturing plugin, produces one geometry estimate per line of the inquiry, following the contract in `shared/contracts/geometry-estimate.md`. That estimate always goes out with `approval.status: draft`, and the skill instructs Claude never to mark it confirmed.

Sign-off belongs to Gate 3, the review point after the design step. There a human estimator turns the draft into something that hours can be derived from. Until the estimator has done that, the estimate remains a draft, whichever way the geometry was obtained.